**Q: Building a trace viewer that nests searches under whatever launched them. With `web_search_20260209` on the Claude API, what links a search to its parent code run?**

The `caller` field does. Under dynamic filtering, Claude writes and runs code that filters search results before they reach the context window. Each nested `server_tool_use` and `web_search_tool_result` pair then carries a `caller` field that identifies the code execution call that made it. The response also contains the code execution tool's result blocks, so your viewer should handle those.

Dynamic filtering needs `web_search_20260209` or later, with Claude 4.6 and later models or Claude Mythos Preview. Microsoft Foundry and Google-managed Claude Models on Google Cloud lack it. On `web_search_20260318` and later, `"response_inclusion": "excluded"` drops nested pairs that completed code execution calls consumed, so keep the default `"full"` for tracing.